When a Claude API request needs to carry over the unspent part of a token allowance from an earlier request, it states that figure in `remaining`; leaving the field out makes it equal to the full allowance. The full allowance for the agentic loop, spanning output, thinking, tool calls and tool results, is written in `total`, and the unit is declared by `type`, whose only value is `"tokens"`. These three fields make up `task_budget`, the object behind the beta task budgets feature.